No access keys in source files: that is the only rule for a Go command-line tool that names and describes hiking routes with Claude on Amazon Bedrock. The Anthropic Go SDK's `bedrock` package handles it by loading the default AWS credential provider chain:

```go
import (
	"context"
	"fmt"

	"github.com/anthropics/anthropic-sdk-go"
	"github.com/anthropics/anthropic-sdk-go/bedrock"
)
// ...
	client := anthropic.NewClient(
		bedrock.WithLoadDefaultConfig(context.Background()),
	)

	message, err := client.Messages.New(context.Background(), anthropic.MessageNewParams{
		Model:     "global.anthropic.claude-opus-4-6-v1",
		MaxTokens: 256,
		Messages: []anthropic.MessageParam{
			anthropic.NewUserMessage(anthropic.NewTextBlock("Name a lakeside loop trail")),
		},
	})
	if err != nil {
		panic(err)
	}
	fmt.Println(message.Content)
```

`bedrock.WithLoadDefaultConfig` is an option passed to `anthropic.NewClient`, and `client.Messages.New` then reaches the `bedrock-runtime` endpoint. One version caution applies to Claude Opus 4.6 and other models numbered 4.6 or lower: API version `2026-10-21`, the latest SDK's default, can draw a 400 error from them on Bedrock. Pin the last major SDK version that predates it.